Public plugin sources, under organization sync on claude.ai's Team and Enterprise plans, must be public repositories on github.com, gitlab.com, or bitbucket.org. Organization sync fetches them without credentials. Any source in `marketplace.json` that doesn't meet one of the private-source conditions (for github.com, your GitHub Enterprise host, or the marketplace's own GitLab host) has to be a public source of this kind. Plugin sources on hosts that these rules don't cover are rejected.